Linking a Claude Platform user profile to an Anthropic organization requires being an admin or owner of that organization. A person without either role can switch to an organization where they have one; otherwise an admin or owner must open the enrollment link. Since any holder can use the link before it expires, share it with the intended end customer alone. The Verification Portal message for someone lacking the role is **Admin access needed**.